A developer about to build a server for a Claude connector has several starting points. TypeScript developers have an SDK at github.com/modelcontextprotocol/typescript-sdk, and Python developers have one at github.com/modelcontextprotocol/python-sdk. Cloudflare offers hosting support with OAuth, and the open specification of the Model Context Protocol (MCP) is at modelcontextprotocol.io. The authority on how to build MCP servers is the MCP documentation, found at modelcontextprotocol.io/docs.